**Q: Our data team has years of metric definitions in dbt and Looker. To get approved queries in Claude Data, do we redo them by hand, and does it take an admin?**

You can use what you have. Certified queries, a beta feature in Claude Data, are the official queries a data team has approved. Your team can certify them directly in Claude, or it can use the definitions it already keeps in dbt, Looker, or Cube through existing MCP connectors. As for who can do it, anyone with write access to a Data artifact can certify. Certified queries are on by default on Team plans and off by default on Enterprise plans.